**Q: I have a customer's email address and want everything about them in one place. Can the Intercom plugin for Claude Code pull that together?**

Yes, that is the job of the plugin's Customer 360 skill. It builds a full customer profile by aggregating four things into a single view: contact info, conversation history, key themes and outstanding items. You invoke it with `/intercom:customer-360` followed by the email address. The sample command in the plugin's Claude marketplace listing is:

```
/intercom:customer-360 jane@example.com
```

Replace the sample address with the address of the customer whose profile you want, and the skill generates the profile from your connected Intercom workspace.